**Troubleshooting: the sandbox policy "isn't fully applied" on an SSH host**

**Symptom.** A Claude Desktop SSH remote session shows: "Your organization's sandbox policy isn't fully applied on `<host>`, so shell commands there may go beyond its limits". The `reason` sent to your collector is `overridden`. On a device that uses the local configuration file, the wording can name the sandbox `set in Setup` instead.

**Causes.** Claude Code runs on the host, and the host's own Claude Code managed settings are interfering in one of these ways:

- They replace your Claude Desktop policy, which happens even if they say nothing about the sandbox.
- They turn the sandbox off or loosen it. From Claude Desktop 20.24353.0, turning it off shows no message, though the event is still sent.
- They hold `sandbox.excludedCommands` entries while `sshHostSandboxUnavailable` is `refuse`.

Claude Desktop 3.6556.1 or later also reports `overridden` when Claude Code's report lists the allowed network hosts and one from your policy isn't among them.

**Fix.** In the host's managed settings, set `parentSettingsBehavior` to `"merge"` and remove any `sandbox` values that conflict with your policy. Where a policy helper supplies those settings, add your policy's sandbox settings to the helper's output instead.

**A second message may follow.** From Claude Desktop 3.6556.1, this message and the policy message, which comes from a separate check, don't stack. Whichever appears first holds the other back until it no longer applies. The collector still gets the held-back check's event, and the **Sandbox** row of `/status` still gives the sandbox's state.

**What a cleared message doesn't prove.** The status is Claude Code's own report. Claude Desktop doesn't compare the sandbox's allowed folders with your policy's, and it doesn't look for network hosts that the remote host's settings add.